"Who goes first, me or the caller?" a new hire asks during training at a software help desk. Marisol, the team lead, is drafting the call script for the desk's shared sessions, which are built on the Zoom Cobrowse SDK, and she needs the order right.

The caller goes first. In the typical flow described by the Zoom plugin's cobrowse-sdk skill, the customer starts the session and receives a PIN. The agent then joins the session using that PIN. The PIN is what the agent joins with, and it is issued to the customer, so an agent has nothing to enter until the customer has started.

Marisol writes the script in that order: ask the caller to start the session, ask for the PIN the caller received, then join with it. Both steps follow SDK initialization and JWT token generation in the skill's flow.